**What config lets agents clone from and push to GitHub on self-hosted Claude Managed Agents?**

In your YAML settings file, put the host under `git.allowed_hostnames` and the branches that agents may push to under `git.allowed_push_refs`:

```yaml
git:
  allowed_hostnames:
    - github.com
  allowed_push_refs:
    - refs/heads/agent/
```

Then apply the change. These settings work the same way for Git hosts other than GitHub.

Choose the branches with care. An agent can force push to any branch you allow, and a force push can erase that branch's history. Only your Git host is able to block a force push, so set up protection for important branches on the host itself.